**Comparison: too specific and too vague when instructing Claude Fable 5**

The author of "A field guide to Claude Fable 5: Finding your unknowns" (claude.com, July 6, 2026) describes two opposite ways that instructions to Claude go wrong. Both rest on a map-and-territory analogy. Prompts, skills and context form the map, while the codebase, the real world and its actual constraints form the territory. The author calls the difference between them unknowns. At each unknown Claude must act on its best guess of what the user wants, and a larger amount of work may expose more of them.

| | Too specific | Too vague |
|---|---|---|
| What Claude does, per the author | It follows the instructions. | It often makes its own choices and assumptions. |
| The drawback | It continues even when a pivot may be more appropriate. | Its choices rest on industry best practices that may not fit the task. |

According to the author, a user who does not account for unknowns fails both ways, which is why the article calls instructing Claude a delicate balance.

The author's response is a set of patterns for uncovering unknowns. Before implementation come the blind spot pass, brainstorms and prototypes, interviews, references and an implementation plan. Implementation notes are kept during the build. Pitches and explainers follow it, along with quizzes.

Visual design illustrates the prototyping pattern. The author finds it difficult to articulate and therefore asks Claude for several design approaches to an artifact, in one example an HTML page with 4 wildly different directions. Another example prompt asks for a mock-up: "Before wiring anything up, make a single HTML file mocking the new editor toolbar with fake data. I want to react to the layout before you touch the real app."